Setting `installationPreference` to `available` ahead of the update was the way to keep an automatic marketplace entry from installing under Claude Desktop v19.9903.0 (2026-12-10). In third-party (3P) deployments, that version let automatic entries install with no commit SHA and track the newest version, both on an organization's own server and for four of Anthropic's marketplaces. The setting that holds these entries is `allowedPluginMarketplaces`.